**Review checklist: claims the custom-connector skill does not allow**

Anyone reviewing a reply produced with the custom-connector skill, part of Anthropic's Claude for Manufacturing plugin, can test it against the skill's rules on unsupported statements.

- **Readiness.** "Works today", "available now" and "nothing needed from IT" may appear only if the run saw evidence: a licence or permission the customer confirmed, an export or report they showed exists, or records shown back. Otherwise the reply names each open condition: whether the licence includes API access, whether the integration user can be granted the scope, whether the deployment is reachable, and whether the export or report exists and who may schedule it.
- **Field mappings.** Each one reads *proposed, unverified* until instance evidence exists.
- **Setup steps.** They match `reference/known-systems.md` word for word, taken from the setup-steps table for the four supported connectors or the *Vendor-published MCP* table for Limble and Onshape. A paraphrased row fails, as does an added step such as "sign in and authorise."
- **Onshape.** The steps are to opt in to Onshape Labs and Subscribe to the FeatureScript MCP Server app. The cost is stated as not public and unconfirmed, and no admin step appears, since none is documented.
- **Registration with Claude.** The table does not describe it, so a menu path or "ask your admin to enable it" is an invention. The reply gives the vendor's MCP address and what it needs, and says that registering it as a custom connector is done by whoever manages connectors for the Claude account.
- **Technical specifics.** Vendor and publisher documentation takes priority. Auth method, paging, endpoint names and rate limits stay *unknown* without an official source in the run, and a community README that disagrees with the vendor is reported as a contradiction.
- **Links and estimates.** Every link was opened in the run, and every effort estimate is marked *provisional* with what it assumes.